Lena, a backend engineer at a logistics company, gives her Claude client a custom timeout with a short connection limit, built from the `httpx` library. She is moving the Anthropic Python SDK from `0.x` to v1 and wonders whether that setup survives.

It needs a small edit. Version 1 moved its HTTP layer from `httpx` to `httpx2`, an API-compatible fork maintained by the Pydantic team. Code that passes `httpx` objects to the SDK, or inspects the ones it gets back, must use `httpx2`. The simplest fix is to alias the import:

```python
import httpx2 as httpx
from anthropic import Anthropic

client = Anthropic(timeout=httpx.Timeout(60.0, connect=5.0))
```

She could instead write `import httpx2` and rename the references. Type annotations change from `httpx.X` to `httpx2.X`. Code that passes only plain values such as `timeout=30.0` likely needs nothing, and re-exports such as `anthropic.Timeout` already point at `httpx2`.